Default effort is the `effort` level that a Claude API request runs at when it sets none, and it is not the same on every model. Claude Opus 5.5, Claude Opus 5.6 and Claude Sonnet 5.6 all default to `medium`. Claude Sonnet 5.5 defaults to `high`, and its effort levels are recalibrated. Swapping Sonnet 5.5 for Sonnet 5.6 in code that never sets effort therefore lowers the level from `high` to `medium`.